Running the TTL walk once per offered cache TTL is how the longer-TTL lever is sized for a Claude API workload. The walk sorts logged request timestamps and counts a prompt-cache hit when the gap to the previous request is <= the TTL (time to live). It is repeated for each TTL that the target platform offers. The difference between the durations' results is the lever's ceiling on the application's real traffic, an upper bound on the benefit.